A beekeeping-supplies shop manages its Anthropic workspaces with a folder of shell scripts full of hand-built URLs. The developer inheriting them wants typed calls in the shop's backend and a quick terminal command for one-off checks, and he isn't sure his language is supported.

It is, as long as the package is recent enough. The Admin API, which manages members, invites, workspaces, API keys and more, is available in every Anthropic SDK in releases from August 26, 2026 on. An older pinned release has to be upgraded first. The entry points are:

```
SDK:  client.beta.organization
CLI:  ant beta:organization
```

Both sit in the beta namespace, and both read credentials automatically from `ANTHROPIC_API_KEY` or `ANTHROPIC_AUTH_TOKEN`.

One group of scripts must stay on raw HTTP if kept: the legacy reports `GET /v1/organizations/usage_report/messages` and `GET /v1/organizations/cost_report` are not in the SDKs.